The heading "Causes measured and decided" collects the edit shapes that have no append-only form, meaning that they cannot naturally be rewritten as pure additions to the conversation. It appears in a preserved-thinking migration report for Claude API models such as Claude Mythos 5.2. Each entry states what was measured, what keeping the edit costs, and which setting was chosen: `"error"`, which fails loudly, or `"drop_block"`, which degrades and keeps serving.